`content_too_large` appears in a result from the Claude API's web fetch tool under either of two conditions. One involves PDFs: the fetched file would take the request past the PDF page or size limits, toward which PDFs and images already in the conversation also count. The other involves content that is not text, HTML, or PDF, such as a ZIP file, that the API estimates won't fit in the remaining context window. The second check doesn't apply to fetches made through dynamic filtering, where Claude's code filters content first.